**Q: Init params for the Zoom Video SDK on Linux: what values does the Zoom plugin's sample bot use?**

The session-join example fills a `ZoomVideoSDKInitParams` struct before calling `initialize()`. It points `domain` at `"https://zoom.us"`, turns logging on with the file prefix `"bot"`, and leaves indirect raw data disabled. All three raw data memory modes, for video, share and audio, get the same value, `ZoomVideoSDKRawDataMemoryModeHeap`:

```cpp
ZoomVideoSDKInitParams init_params;
init_params.domain = "https://zoom.us";
init_params.enableLog = true;
init_params.logFilePrefix = "bot";
init_params.videoRawDataMemoryMode = ZoomVideoSDKRawDataMemoryModeHeap;
init_params.shareRawDataMemoryMode = ZoomVideoSDKRawDataMemoryModeHeap;
init_params.audioRawDataMemoryMode = ZoomVideoSDKRawDataMemoryModeHeap;
init_params.enableIndirectRawdata = false;
```